Ines builds an internal dashboard for a publishing house and wants to show each skill under a readable name. She has three worries: whether the name can be missing, how long it can run, and whether it can serve as the table's key.

The `anthropic_skill` data source in the Anthropic Terraform provider (`anthropics/anthropic`, in public beta) reads a skill and returns `display_name`, a read-only String. It is a human-readable, single-line label for the Skill, with a maximum of 255 characters. The label is always set: when it was omitted at creation, it is derived from the `name` in the frontmatter, the metadata header, of the SKILL.md file. It is not unique, however, so two Skills can share a label. Ines sizes her column for 255 characters, skips the empty-name fallback, and keys her rows on the unique `id` attribute.

```hcl
output "label" {
  value = data.anthropic_skill.editing.display_name
}
```